For a new agentic coding or knowledge-work project on Claude Opus 5.6, the suggested path is to begin at the default, write it into the request explicitly, and experiment from there with real tasks. If quality survives a drop to `low`, keep the lower setting. If a level above `medium` improves results enough to be worth the expense, adopt it. Adaptive thinking is always on for this model, so this five-level setting, the effort parameter, is what chiefly determines thinking volume and request cost.